**Q: MCP server exposes a prompt. Send it to Claude from Python how?**

Fetch the prompt with your own Model Context Protocol (MCP) client, then convert each of its messages with `mcp_message`. That helper, from `anthropic.lib.tools.mcp` in the Anthropic Python SDK, turns an MCP prompt message into the Claude API's message format. With an `AsyncAnthropic()` client called `client` and an initialized MCP session called `mcp_client`:

```python
from anthropic.lib.tools.mcp import mcp_message

prompt = await mcp_client.get_prompt(name="my-prompt")
response = await client.beta.messages.create(
    model="claude-opus-5-6",
    max_tokens=1024,
    messages=[mcp_message(message) for message in prompt.messages],
)
```

The Python helper takes a single message, which is why the example loops over `prompt.messages`. Install it with `pip install "anthropic[mcp]"` on Python 3.10 or later.